Archiving a subagent affects the scheduled deployments whose agent still references it. In Claude Managed Agents (beta), a scheduled deployment starts sessions of an agent on a cron schedule, and the next time such a schedule fires, session creation fails and the deployment is paused. To confirm the cause, look at the failed entry in the deployment's run history: its error type reads `agent_archived_error`.